**Q: My guess is TAMKO discovered large language models first and then went looking for something to use them on. Right?**

The order was the reverse. TAMKO Building Products set its goal in 2022: plant processes that largely run themselves, where a process is started and then adjusts and corrects itself toward its target. CEO David Humphreys said in his interview with Anthropic that the roofing manufacturer already had years of data and the discipline to use it. What it lacked was an engine that could make sense of such complex data. Large language models entered the picture later. Humphreys said that when he saw what they could do in early 2024, he knew they were the missing piece for the goal TAMKO had set two years earlier.